**I work at a large company and assumed Lovable was only for solo founders who can't code. Do bigger organizations use it at all?**

They do. Non-technical founders are one of the groups that Lovable serves, but Anthropic's case study on the company also lists teams of all sizes and large enterprises. The enterprises it names are Microsoft, Uber, HubSpot and Zendesk. Lovable's product turns a plain-language description of an app into production-grade software and lets users refine it in conversation, and by Anthropic's account its customers range from individual founders to those large companies.